Seventy to 75 percent is the typical industry benchmark for the share of support tickets settled in the first interaction with the customer, while top performers get to at least 80 percent. A team evaluating Claude as its ticket router can read a high value as a sign that routing is efficient and that support teams are well prepared. This share is known as the first-contact resolution rate, and it belongs to the success criteria that might be useful regardless of whether an LLM is used.